Marking a missing probability of success as "pending" would send an advisor chasing a connector problem that doesn't exist, when the planning platform has simply reported that the household has no plan. Showing zero or quietly omitting the figure is ruled out too. The correct label, for both the probability and the goals, is not applicable, while net worth appears in the document as usual. The `/pre-meeting` skill in Anthropic's Claude for Financial Advisors plugin gives Claude this handling for platforms such as MoneyGuide.